# Before-and-after check: overriding the beta header in `ant`

A developer wants to opt into a different schema version for agents, a beta resource of the Claude API, using the `ant` CLI. Commands under the `beta:` prefix send the appropriate `anthropic-beta` header automatically, and `--beta <header>` exists only to override that default. Recording the default first makes the change easy to verify.

**Baseline.** The developer runs the listing command with `--debug`, which prints the HTTP exchange:

```bash
ant --debug beta:agents list
```

```text
GET /v1/agents HTTP/1.1
Host: api.anthropic.com
Anthropic-Beta: managed-agents-2026-04-01
Anthropic-Version: 2026-10-21
Authorization: Bearer <REDACTED>
...
```

Three observations come out of these opening lines:

1. The default beta header for listing agents in this trace is `managed-agents-2026-04-01`. The developer never typed it.
2. The request is `GET /v1/agents` on `api.anthropic.com`. Beta status is expressed through a header, and the `beta:` text from the command does not occur in the path.
3. A separate header, `Anthropic-Version`, has the value `2026-10-21` in this example. It too was sent without appearing on the command line, and it is a different header from the one that `--beta` overrides.

**Check the flags.** Appending `--help` to the subcommand lists the flags and parameters it takes:

```bash
ant beta:agents list --help
```

**Compare.** The developer repeats the debug run with `--beta` and the desired header value, then reads the `Anthropic-Beta` line in the new trace against the baseline. If the default schema is the one wanted, the `--beta` flag is unnecessary and can be left off.